**`error.message` and the request ID: what to record**

`error.message` and the request ID are the two items to log for every request that the Claude API refuses under linked billing, a beta feature of Claude Platform OAuth. Store the message whole. The ID is what you send to Anthropic support or your account team when a refusal can't be explained from your side. The refusal itself has no cost: if the API turns a request down before Claude begins replying, neither you nor the customer is billed.